**Q: I added a route for a new MCP server on our main install only. The other install of the same Claude Enterprise MCP tunnel is really just a backup, so it can wait, right?**

No, add the route to the other install as well. A second install isn't a passive backup that sits idle until the first one fails. On a Claude Enterprise MCP tunnel, any tunnel client that is connected can receive a request, so with two installs a request for your new MCP server can land on either one.

For that reason, every install of the tunnel needs the same routes. On Docker Compose, an added host starts out with a copy of the first host's `config/` directory and `docker-compose.yaml`. Treat a route change as a change to all installs, whether they run on clusters or on hosts.